Does Claude Managed Agents require an SDK? It does not: plain cURL calls can create environments, agents and sessions under the `managed-agents-2026-04-01` beta. The caller identifies itself with an API key, which is usually kept in an environment variable named `ANTHROPIC_API_KEY`, and declares its bodies as JSON. Those two jobs fall to the headers `x-api-key` and `Content-Type`, shown here beside the version and beta headers in a reusable bash array.

```bash
export ANTHROPIC_API_KEY="your-api-key"

HEADERS=(
  -H "Content-Type: application/json"
  -H "x-api-key: $ANTHROPIC_API_KEY"
  -H "anthropic-version: 2026-10-21"
  -H "anthropic-beta: managed-agents-2026-04-01"
)
```